**Should I have Claude write the slides first and drop our template on afterward, or the other way round?**

Apply the template first. The best practice for Claude for PowerPoint is to start with your client or corporate template already loaded in the deck and only then ask Claude to generate content. Claude reads the deck's template and builds slides with the layouts, fonts, and colors from the slide master, so the template has to be in place for Claude to use it. With it loaded, you can refer to its layouts directly, for example: "Add an executive summary slide using the one-column content layout." Afterward, verify that the result matches your organization's brand guidelines.